**"Not eligible" for HIPAA, although nothing is stored after the response**

Returning output in the API response and storing nothing server-side afterward does not amount to HIPAA eligibility on Claude Platform. A case in point is the beta feature where a faster executor model gets mid-generation guidance from a more capable advisor model. It qualifies for zero data retention, subject to restrictions on Covered Models like Claude Opus 5.6, yet its HIPAA status is "Not eligible". That feature is the advisor tool, type `advisor_20260301` on the Messages API.